Composite Mode and Component Mode are the two UI modes of the Zoom Video SDK UI Toolkit, Zoom's pre-built video interface for web apps. The Zoom plugin's pre-built video UI guide calls Composite Mode the easiest: a single `joinSession` call produces the complete video UI. Component Mode is meant for custom layouts. It also calls `joinSession`, then shows the controls, chat and users components in containers the developer chooses.

```javascript
// Composite Mode
uitoolkit.joinSession(container, config);

// Component Mode
uitoolkit.joinSession(container, config);
uitoolkit.showControlsComponent(controlsContainer);
uitoolkit.showChatComponent(chatContainer);
uitoolkit.showUsersComponent(usersContainer);
```